Dimitra runs infrastructure for a logistics company with warehouses in several countries. Her leadership wants to roll out Claude across many teams and systems at once, and she needs someone at Anthropic to help with a rollout of that size. Her colleague Dev, meanwhile, only wants to begin using Claude this week.

The Contact sales page on claude.com (https://claude.com/contact-sales) covers both cases. According to that page, Anthropic's sales team can provide resources for custom support with the Claude API or with large, complex deployments. A rollout like Dimitra's fits that description, so contacting sales through the page is her route.

Dev's situation is different. For anyone who wants to get started now, the page points to Anthropic's self-serve plans, which he can explore instead of going through the sales team.